Three questions have to be handled before the rest of a law school clinic's setup begins: who is running it, whether the ethical and confidentiality preconditions are met, and what integrations are connected. The first is a check that the user is the supervising attorney. Answers go into `~/.claude/plugins/config/claude-for-legal/legal-clinic/CLAUDE.md`, under `## Who's using this` and `## Available integrations`. This opening stage is called Part 0, and it starts the interview in the `cold-start-interview` skill of the `legal-clinic` plugin, part of Anthropic's anthropics/claude-for-legal GitHub repository.